An event planner named Noor gets an answer about a venue contract and wonders whether her shared files were actually checked or only her chat messages.

Anthropic's Enterprise Search plugin addresses this in its source-management skill. The skill tells Claude to track each source's availability during a session, as available, not connected or rate limited. Its example status display looks like this, with `~~` names as placeholders for connected tools:

```
Source Status:
  ~~chat:        ✓ Available
  ~~email:        ✓ Available
  ~~cloud storage:  ✓ Available
  ~~project tracker:        ✗ Not connected
  ~~CRM:   ✗ Not connected
  ~~knowledge base:      ⚠ Rate limited (retry in 2 min)
```

It also tells Claude to include which sources were searched when reporting results, so that the user knows the scope of the answer. That list tells Noor whether cloud storage was covered.